# Welcome Note to a New Teammate: How Our Reviewer Is Wired

You are inheriting a code reviewer built on Claude Managed Agents (beta header `managed-agents-2026-04-01`), driven with raw cURL. It has two parts, created in a fixed order.

The first part is the agent, a stored configuration created with `POST /v1/agents`. Ours is named "Code Reviewer", runs on `claude-opus-5-6`, and has a top-level `system` prompt: "You are a senior code reviewer. Be thorough and constructive." Its `tools` array has two entries. One is our own `run_linter` custom tool. The other is this toolset, with both web tools switched off:

```json
{
  "type": "agent_toolset_20260401",
  "default_config": { "permission_policy": { "type": "auto" } },
  "configs": [
    { "name": "web_fetch", "enabled": false },
    { "name": "web_search", "enabled": false }
  ]
}
```

Enable a web tool only when the job as described needs the web. Under `auto`, a call can pause for approval. If nobody is watching the run, answer `deny`, and never answer `allow` to every paused call.

You will not find the repository in that agent body, which carries only `name`, `model`, `system` and `tools`. The repo, its token and its branch belong to the second part, the session. Once the agent exists, we send this to `POST /v1/sessions`:

```json
{
  "agent": { "type": "agent", "id": "agent_abc123", "version": 1 },
  "environment_id": "env_abc123",
  "async_tools": { "type": "enabled" },
  "title": "Code review session",
  "resources": [
    {
      "type": "github_repository",
      "url": "https://github.com/owner/repo",
      "mount_path": "/workspace/repo",
      "authorization_token": "ghp_...",
      "checkout": { "type": "branch", "name": "feature-branch" }
    }
  ]
}
```

The `resources` entry has five fields: its type, the GitHub address, the path where the repo is mounted, the token, and a `checkout` object naming the branch.